**Explaining why an MCP request was cancelled**

A cancellation in the Model Context Protocol (MCP), version 2026-07-28, can come with a short explanation such as "User requested cancellation". That explanation MAY end up in a log or be shown to the user, and the sender is free to leave it out. It travels next to the ID of the cancelled request in the params of `notifications/cancelled`, whose type is `CancelledNotificationParams`. The string field for it is called `reason`.

```json
{
  "jsonrpc": "2.0",
  "method": "notifications/cancelled",
  "params": {
    "requestId": "123",
    "reason": "User requested cancellation"
  }
}
```